One identifier per model covers five platforms: the Claude API, Claude Platform on AWS, Microsoft Foundry, Claude Models on Google Cloud (Google managed) and Claude Models on Google Cloud (Anthropic managed). On each of them, Claude Haiku 5.5 is `claude-haiku-5-5`, Claude Sonnet 5.6 is `claude-sonnet-5-6`, Claude Opus 5.6 is `claude-opus-5-6` and Claude Fable 5.2 is `claude-fable-5-2`. These strings are the Claude API model IDs.